End-customer attribution on the Claude API isn't limited to Messages calls. When you count tokens, submit a Message Batch or use OpenAI SDK compatibility for an end customer, their `uprof_` user profile ID is supplied just as it is elsewhere, in the `anthropic-user-profile-id` header. Placing `user_profile_id` in the body of a `/v1/chat/completions` request has no effect, because the API disregards it there, so that endpoint needs the header too.